**My permission callback never fires for Write calls**

*I've wired up permission handlers before, and I expected this one to see every tool call. What am I missing in the Python Agent SDK?*

The `can_use_tool` option of `ClaudeAgentOptions` (a `CanUseTool` callback, default `None`) runs only when the permission flow falls through to a prompt. Calls auto-approved by `allowed_tools`, allow rules, or `permission_mode` skip it. Check whether `Write` is being approved through one of those, and leave gated tools out of `allowed_tools`.

```python
from claude_agent_sdk import ClaudeAgentOptions
from claude_agent_sdk.types import PermissionResultAllow, PermissionResultDeny


async def handler(tool_name, input_data, context):
    if tool_name == "Write":
        return PermissionResultDeny(message="Write not allowed")
    return PermissionResultAllow(updated_input=input_data)


options = ClaudeAgentOptions(can_use_tool=handler)
```

There is an exception: an allow rule doesn't pre-approve the actions that no permission mode auto-approves.